The next hire needs the same plan with different details, so a request that worked in Claude is worth keeping. Where skills are turned off, that means holding on to the original message and sending it again. Otherwise, a message in the same chat can ask Claude to convert the conversation, and the result gets saved. One trial in a fresh project chat with identical details shows whether both plans agree. From then on, swap in the new manager's notes and type /first-week-plan, the name of the saved skill, with the hire's details.